"Why not just turn it all the way up?" asks the founder of a structural engineering tool that has Claude Opus 4.8 review complicated load calculations. Cost is secondary to her, and she assumes that the top setting is always the safest choice.

The top level of the effort parameter, the control that trades token spend for intelligence, is `max`. On Claude Opus 4.8, `max` can deliver performance gains in some use cases, and intelligence-demanding tasks like these reviews are the kind worth testing it on. It carries two cautions: the extra token usage might bring diminishing returns, and the setting can sometimes be prone to overthinking. A practical test is to run a set of representative calculations at `max` and at a lower level such as `xhigh`, then keep `max` only where the results improve.